Starting Claude Code from a subdirectory limits file access to that subtree until you grant more. At launch, it loads the CLAUDE.md file of that directory along with those of its parent directories. For example, a session started from `packages/api/` loads `packages/api/CLAUDE.md` and the root `CLAUDE.md`, and no instructions from `packages/web/` enter the context. Choose this starting point when work is scoped to one package or subsystem.